Suppose a function that assembles Claude API requests writes the current time into the system prompt, or places a per-request ID inside a tool schema. Someone estimating the application's costs from its code should record that, along with how big the system prompt and tool schemas are overall. These observations make up the prefix item of a code-based cost profile, which covers the size of the system prompt and schemas plus any dynamic values interpolated into them.